**Async tools: what code checks do and don't stop**

Async tools on the Claude Messages API, which let a tool's result arrive long after its call, depend on checks in the application's own code to guard risky steps. Tool output can't get past those checks. It can still change which approved step or listed value Claude uses, and when. Treating all tool output as untrusted, saying where third-party text came from, and escaping angle brackets lower this risk but don't remove it.